Claude Tag, the Claude app that works in Slack channels, can still be invited to an unapproved channel after an Enterprise organization has limited it to approved ones. Any member of the workspace is able to invite `@Claude` there. Claude stays silent in that channel, and an @-mention produces a notice that Claude is disabled in the channel instead of a reply.